The event stream of a language-tutoring app shows the agent saving a note about a student's trouble with verb endings. The developer looks in the memory store a moment later, finds nothing new, and wonders whether the agent needed some special save tool.

It did not. In a self-hosted sandbox for Claude Managed Agents (beta), a memory store is downloaded to a directory under `/mnt/memory/`, and the agent handles those memories with the very file tools it uses in its working directory. Its `write` and `edit` calls modify the local copy only.

The note reaches the store when the worker, the process serving the session on the developer's host, performs its next sync. Every sync goes both ways: memories that changed in the store are written to disk, and files the agent changed are uploaded. Until then, the store lagging behind a successful `write` is expected.